# The two webhooks of the Linear × Claude Managed Agents bridge, compared

A webhook is an HTTP POST that a service sends to a registered URL when an event happens. The bridge in anthropics/claude-quickstarts receives two of them, one from Linear and one from Anthropic. Here `<url>` is the bridge's public address.

| | Linear → bridge | Anthropic → bridge |
|---|---|---|
| Registered in | Administration → API → OAuth Applications → Create new | Claude Console, Manage → Webhooks |
| Endpoint | `<url>/linear-webhook` | `<url>/managed-agents/webhook` |
| Events | Agent session events | `session.status_idled`, `session.status_terminated` |
| Credentials to copy | Client ID, client secret and webhook secret, into `.env` | The `whsec_…` secret, into `ANTHROPIC_WEBHOOK_SIGNING_KEY` |
| Other requirement | Callback `<url>/oauth/callback`; Developer URL is any real `https://` URL (cosmetic) | Same workspace as the bridge's Anthropic credentials |
| Typical failure symptom | "Thinking…" never appears | "Thinking…" appears, but no reply |

Each failure is checked differently. For the Linear side, verify the app's webhook URL and that ngrok is running. A logged `ignored event from org …` shows that another workspace installed first or that this one isn't listed in `LINEAR_ALLOWED_ORG_IDS`.

For the Anthropic side, `curl localhost:4040/api/requests/http` shows ngrok's request log. An absent POST to `/managed-agents/webhook` indicates a workspace mismatch or an unsaved endpoint, and a 401 indicates mismatched signing keys. A missing reply can also come from the final step: `could not post to linear=…` states the cause, usually an absent `.linear-tokens.json` entry, which reinstalling at `/oauth/authorize` fixes.

The Anthropic webhook has a naming quirk. According to the quickstart's setup guide (`skill.md`), the docs say `X-Webhook-Signature`, while real deliveries carry `Webhook-Signature`, `Webhook-Id` and `Webhook-Timestamp`, following the Standard Webhooks spec. The SDK's `webhooks.unwrap()` handles this, so only hand-written verification is affected.